**Turning Code on or off in Claude Desktop on 3P**

Code is the part of Claude Desktop on 3P (third-party) in which Claude writes code and runs it. Administrators decide whether it is enabled through one true-or-false managed setting, available from version 1.2581.0 onward and switched on by default. In the app the setting appears as "Allow Code", and in a configuration it is written as `isClaudeCodeForDesktopEnabled`.